An IT administrator delivers Claude Code's managed settings from two sources and has them combined. Both sources list AWS credential pairs for the sandbox, and after an upgrade only one list shows up on developers' machines.

The combining is set with:

```
managedSourcesBehavior: "merge"
```

Claude Code 2.1.257 changed how that mode treats two keys, `sandbox.credentials.awsPairs` and `sandbox.ripgrep`. Each is now taken whole from the highest managed source that sets it, instead of being built by combining the values from the sources. The list he sees is therefore the one from the higher source, and the lower source's entries are not added to it. To have every pair apply, he puts the complete `sandbox.credentials.awsPairs` value in the highest source that sets it, and the same holds for `sandbox.ripgrep`.